**When SSH Code sessions need a launcher for AWS files**

Two situations make a launcher necessary for Code sessions over SSH in Claude Desktop on 3P, the app's third-party inference deployment. One is an AWS config folder that lies outside the home folder on the local computer. The other is an unset `inferenceBedrockProfile` combined with `~/.aws`: the sessions fall to the `default` profile, which is never taken from `~/.aws`. Otherwise the AWS files are read on the host, under the user's home folder, from the folder matching the local setting. That setting is `inferenceBedrockAwsDir`, which has no effect on Amazon Bedrock Mantle.